An engineering lead wants to put a language model into an existing workflow and asks the legal team whether he can simply go ahead.

One sample reply in the `is-this-a-problem` skill, a quick triage tool in the product-legal plugin of Anthropic's `claude-for-legal` repository, covers this kind of question. It uses the ⚠️ verdict, which means the request needs a look:

```
⚠️ Needs an AI governance triage — adding an LLM to this workflow means we need
to check the use case against the registry and confirm an AIA is done before it
ships. Takes a day. Want me to run `/ai-governance-legal:use-case-triage` now?
```

Two things have to happen before shipping: the use case is checked against the registry, and the AIA is confirmed done. The skill's trap check gives the reason, which is that adding AI may be a new use case not in the registry and may trigger an AIA requirement. The reply offers to run `/ai-governance-legal:use-case-triage`.